**Troubleshooting Enterprise Admin API key scopes**

Scopes are the permissions held by an Enterprise Admin API key. These entries cover cases where a key behaves differently from what its scope list seems to promise.

**The key holds a Compliance API scope, but Compliance API calls don't work.**
Check whether the Compliance API is on. The scopes `read:compliance_activities` (which reads the Activity Feed), `read:compliance_user_data`, `delete:compliance_user_data` and `read:compliance_org_data` function only while it is.

**A chat was deleted, but a Claude Docs document from it still exists.**
That result is expected. Deleting a chat removes its other artifacts and leaves its code artifacts, and Claude Docs documents are code artifacts. The `delete:compliance_user_data` scope can delete them too, since it covers code artifacts as well as chats, files, projects and project documents.

**The key holds `write:connector_requests` but cannot read members' requests.**
In the Connectors API (in beta), that scope approves and denies connector requests and sets and removes blocks. Add `read:connectors` to read requests, blocks, the organization's connectors and what each custom role allows on them.

**The key can see the IP allowlist but cannot change it.**
It probably holds `read:ip_allowlist`, which only reads the list. The scope `write:ip_allowlist` both reads and replaces it. The IP allowlist endpoints are in beta.

**Claude Code managed settings for a different organization are out of reach.**
Both scopes of the Claude Code Managed Settings API (in beta) act only on the organization where the key was created. Within it, `read:claude_code_managed_settings` reads whether settings apply organization-wide or by group, the group order, each group's settings and the defaults for everyone else. `write:claude_code_managed_settings` changes that choice and the order, creates, replaces and deletes group settings, and sets, replaces and clears the defaults.